**Event discovery in the Blackbaud connector**

Event discovery is the part of the Blackbaud connector that lets Claude search fundraising events in Raiser's Edge NXT by name or keyword and retrieve details like dates, locations and funds raised. A typical request is "Find any events titled 'Annual Gala' and show details including attendance and funds raised." Event research of this kind suits planning future events, comparing performance and researching past activities.